A regulatory affairs specialist at a small device company closed her laptop halfway through drafting a study plan and wants to know whether she must start over tomorrow.

She does not. The clinical-trial-protocol skill in Anthropic's anthropics/healthcare GitHub repository saves its progress in waypoints, which are files stored in a `waypoints/` directory. In Full Protocol mode, the mode that runs Steps 0 to 5, the skill begins by checking for one file:

```
waypoints/intervention_metadata.json
```

If that file exists, the skill loads the metadata, reads the `completed_steps` array and resumes from the next incomplete step. If no metadata exists, it starts from Step 0, which collects information about the device or drug. To continue her work, she restarts the skill and selects Full Protocol from the menu.